A board-game publisher runs long playtest simulations through Claude and wants to pick up yesterday's conversation after a crash. In the saved history, two simulations still look as if they are underway.

With async tools on the Messages API, a slow call is first answered with `status: "running"` and gets its final `tool_result` later. When the loop shuts down, normally or after an error, close out every open call. Finished calls get their real results. Unfinished ones get `"status": "failed"` and text that names the work. Anthropic's Python loop does this in `finally`, where `take_finished(0)` collects finished calls without waiting and `add_results` puts results into `messages`:

```python
finally:
    unsent = take_finished(0)
    for tool_use_id in running:
        content = f"{packages[tool_use_id]}: This tool call was stopped before it finished. Its outcome is unknown."
        unsent.append({"type": "tool_result", "tool_use_id": tool_use_id, "content": content, "status": "failed"})
    if unsent:
        add_results(unsent)
```

`running` and `packages` track open calls and their labels by `tool_use` id. No request is sent here; the results matter if the conversation is sent again. Save `messages` in this block too, even if the loop failed.